**Three clouds, so three platforms? I'm putting a number in a planning doc about Anthropic's linked cloud accounts and want it right.**

Write five. A linked cloud account is an AWS account, Google Cloud project, or Azure subscription that you've proved you administer, and the three kinds don't cover one platform apiece:

* An AWS account link covers two: Amazon Bedrock and Claude Platform on AWS.
* A Google Cloud project link covers two: Claude Models on Google Cloud (Anthropic managed) and Claude Models on Google Cloud (Google managed).
* An Azure subscription link covers one: Claude in Microsoft Foundry.

Two plus two plus one gives five platforms across three clouds. Each link covers its platforms inside the specific account, project, or subscription that was linked.